Marisol, a new communications associate at a furniture maker, wrote her first all-staff recap like a reporter: "The company opened a second workshop," followed by five sentences of background. Her manager said it sounded like an outsider wrote it and ran too long.

Both complaints are addressed by the company newsletter guide in the internal-comms skill of Anthropic's anthropics/skills GitHub repository. It asks Claude for bullets that are short and to the point, each probably no longer than about 1-2 sentences. It also asks for the "we" voice, because the writer is part of the company, and says many bullets should say "we did this" or "we did that."

Following that advice, Marisol's item becomes one bullet that begins "We opened a second workshop," with at most one more sentence after it.